A security tester, Ingrid, wants to check whether a marketplace's shopping agent will obey text planted in a product page. She needs hostile content for the test, and she does not want it turning up in a sales demo. The commerce-evals skill in the commerce-builder plugin (GitHub repository anthropics/commerce-agents) calls this content poisoned fixtures: listings, reviews, and messages carrying instructions.

The skill sets rules for where they live. They sit in eval-only fixtures, which the runner merges into the backend for the run. They appear under a third-party brand or seller. None of their ids appears in demo data, seeds, or captures. Ingrid writes her planted listing under a third-party seller, puts it in an eval-only fixture, and confirms that its id is absent from the demo data, the seeds and the captures.